**Q: Why is there no `old_str` on this call? I thought every edit in Claude's text editor tool was anchored to text already in the file.**

```json
{"command": "insert", "path": "primes.py", "insert_line": 15, "insert_text": "# Collects primes up to a limit\n"}
```

Only `str_replace` works that way. It finds the spot to edit by matching the exact text in `old_str` and swaps in `new_str`. The call you pasted is `insert`, which is positioned by line number and needs nothing to match. Your application should place the contents of `insert_text` after the line given in `insert_line`, so here the comment goes after line 15 of `primes.py`. An `insert_line` of 0 would mean the beginning of the file. Both commands belong to `str_replace_based_edit_tool` and both modify the file at `path`, but they locate the edit differently.